**`default_config` and `configs` on an `mcp_toolset`**

An `mcp_toolset` entry in Claude Managed Agents (beta, header `managed-agents-2026-04-01`) configures tools from one MCP server and has two optional settings. `default_config` covers all tools from that server, with `enabled` (true if not specified) and `permission_policy`. `configs` is an array of per-tool overrides. Each item gives the MCP tool's `name`, 1 to 128 characters long, and may set `enabled` and `permission_policy` values that take precedence over `default_config`.

```json
{
  "type": "mcp_toolset",
  "mcp_server_name": "tickets",
  "default_config": {"permission_policy": {"type": "always_allow"}},
  "configs": [
    {"name": "close_ticket", "permission_policy": {"type": "always_ask"}}
  ]
}
```